A billing dashboard built on Claude API responses may need to show code execution activity next to token counts. The token counts are at the top level of `usage`, and the tool figure is nested one level deeper:

```json
{"usage": {"input_tokens": 105, "output_tokens": 239, "server_tool_use": {"code_execution_requests": 1}}}
```

Here the dashboard would read 105 from `input_tokens` and 239 from `output_tokens`. The value 1 for the code execution tool comes from the `code_execution_requests` field within `server_tool_use`.